Suppose a cleanup script reads `/notes/todo.md` from a Claude Managed Agents memory store (public beta, text files kept between sessions), and another writer changes the text before the script writes back. The hash in the script's `content_sha256` precondition now describes an outdated version, so `client.beta.memory_stores.memories.update` in the Python SDK is rejected with status `409`. The script should fetch the memory again and retry its edit against what is stored now. The API names this failure `memory_precondition_failed_error`.